**Q: Before rolling back a self-hosted Claude Managed Agents upgrade, what should I check if our agent identity key has changed since that release was running?**

Look at what the old release will boot from, which is its old values files or Compose directory. If those hold an earlier signing key, or name one, replace it with the key currently in use and its files before you roll back. In that situation, also make `published_key_files` match the settings in use. The old list is a risk because it can return a leaked key to the key set you publish. These checks apply whether the key changed through a planned rotation or because of a leak.